**Q: Since the Claude API lets me pass thinking blocks to a different model, the new model always picks up the earlier reasoning, right?**

Not always. Being allowed to send the blocks is different from a guarantee that they are used. Thinking blocks hold the record of Claude's reasoning on earlier turns, and you can send them unchanged after switching Claude models mid-conversation. The API then drops any block that the receiving model can't read, and it doesn't bill you for a dropped block. As a result, some model switches keep the earlier reasoning and others lose it. Don't design a multi-model workflow on the assumption that the reasoning survives every handoff.